Dmitri, a data analyst who wrote a small weather tool server in Python, points his Rust chatbot at the script's path and the server does not launch. The chatbot is the client from the Rust version of the Model Context Protocol (MCP) "Build an MCP client" tutorial.

The arguments after `cargo run --` must form a complete command. A Python script is not necessarily executable by itself, so an interpreted server script needs its runtime named in front of it:

```bash
# Correct
cargo run -- python ./server/weather.py
cargo run -- node ./server/build/index.js

# Incorrect: a Python script is not necessarily executable by itself
cargo run -- ./server/weather.py
```

Should the command then not be found, Dmitri has two options. He can give its absolute path, or he can verify that it is available in his `PATH`.